**Q: I'm new to this. I noticed something called Dremio Cloud in the Claude marketplace. What is it for?**

Dremio Cloud is a Claude marketplace listing for working with data kept in a lakehouse. Its tagline is "Analyze and get insights from your lakehouse data," and the page offers an "Add to Claude" option. Underneath it is Dremio's Model Context Protocol (MCP) server, which Dremio provides so that AI agents can reach enterprise lakehouse data. The listing describes that server as letting agents securely access, query and reason over the data through Dremio's unified semantic layer, and it names seven tools, including RunSqlQuery and SemanticSearch.